**Choosing a component in the GC AI plugin for Claude**

The GC AI plugin in the Claude marketplace works with a user's GC AI legal knowledge base. Its listing describes four components for legal work, each with its own stated use, and the choice among them follows from what the user wants done.

**If a new matter, deal or case is starting,** use organize-matter. A matter is a GC AI project, and organize-matter groups documents into one so that later review and later questions are scoped to it. The same component applies when no new deal or case is involved but the user wants a set of files kept and worked on together.

**If there is a legal question to answer,** use ask. It grounds the question in the user's GC AI knowledge base and can optionally target specific documents. Legal research and summarization belong here, as does Q&A over the user's own files, playbooks and skills.

**If a contract or document needs to be checked or redlined,** use review-document. It reviews one or more documents against a GC AI playbook and returns a summary of the findings. A request to run a document through a review playbook also calls for this component.

**If the whole task should be handed off,** use gc-ai-analyst. It runs a complete GC AI legal task autonomously, from start to finish, and then reports back with cited findings. The task can be uploading documents, running a review playbook, or asking grounded questions, so its range overlaps with that of ask and review-document. What the listing adds for gc-ai-analyst is the autonomous, end-to-end run and the cited report.